Only findings confirmed by a clean agent, a validator that never sees the original trace or notes, enter the numbers; whatever is refuted or left unresolved is kept in a separate record outside every count. The numbers themselves cover entry points, LoC ahead of each boundary in absolute terms and as % of a defined "core", items per boundary and intent class, state-ordering findings by shape, and unintended-early and boundary-bookkeeping findings by boundary. This measurement set is required by the Claude Security plugin's Early Reachability Audit.